**I learned the hard way that Managed Agents agents can't be deleted. Does the same go for sessions? What calls do I get for them?**

Sessions differ from agents here: you can either delete or archive a session, while an agent can only be archived. Claude Managed Agents (beta, header `anthropic-beta: managed-agents-2026-04-01`) provides six session endpoints:

```
GET    /v1/sessions                       ListSessions
POST   /v1/sessions                       CreateSession
GET    /v1/sessions/{session_id}          GetSession
POST   /v1/sessions/{session_id}          UpdateSession
DELETE /v1/sessions/{session_id}          DeleteSession
POST   /v1/sessions/{session_id}/archive  ArchiveSession
```

ListSessions is paginated, so cleanup code should walk through the pages instead of treating one response as the complete set. In the Go SDK, the corresponding methods are `client.Beta.Sessions.List`, `New`, `Get`, `Update`, `Delete` and `Archive`.